Interactive sessions in the Claude Agent SDK for Python are handled by ClaudeSDKClient, whose code is in `client.py`. For a one-shot query, the function to look for lives in `query.py`, and anyone searching for the SDK's type definitions will find them in `types.py`. These three files sit together in the main package of the anthropics/claude-agent-sdk-python repository, the directory `src/claude_agent_sdk/`.